# Cutover runbook: a `computer_20250124` agent changes models

**Scope.** This runbook covers a Claude API desktop agent that uses the `computer_20250124` or `computer_20251124` version of the computer use tool, both of which are in beta. The tool gives Claude screenshot, mouse and keyboard control of an environment that the application runs.

**Step 0: confirm that the work is due.** An integration on either version keeps running as it is on the models listed for that version. The upgrade becomes necessary when the target model accepts `computer_toolset_20260801` but not the version in use, as Claude Opus 5.6 does. Both versions follow the same ten changes, and those changes ship together. The steps below cover three of them.

**Step 1: leave the beta namespace.** Stop sending `anthropic-beta: computer-use-2025-01-24` or `anthropic-beta: computer-use-2025-11-24`. In SDK code, remove `betas`, which is `Betas` in C# and Go, `.addBeta()` in Java and `.add_beta()` in Rust. Make the Messages API call with the standard client.

**Step 2: rewrite the `tools` entry.** Change `type`, then delete `name`, `display_width_px`, `display_height_px`, `display_number` and `enable_zoom`, since the toolset rejects all five. An earlier entry that never set `enable_zoom` maps to this:

```json
{
  "type": "computer_toolset_20260801",
  "configs": {
    "zoom": { "enabled": false }
  }
}
```

**Step 3: check batch handling.** Claude can return several actions in one turn, called a batch action. Execute them one after another, stop when one fails, and answer every block that is left with this exact text:

`Not executed: an earlier computer action in this turn failed.`

**Fallback.** If the loop cannot run batches by cutover day, use the tool parameters to hold Claude to a single action per turn.